**Claude Computer Use Demo**

The Claude Computer Use Demo is the interface of Anthropic's reference implementation for computer use, available once its Docker container is started. The left side holds a chat interface for talking to Claude. The right side holds a browser environment, running Firefox, where Claude can interact with web pages and applications. The chat panel warns never to give access to sensitive accounts or data.